**Quick pass or deep scan: on-demand security checks in Claude Code**

For a single security check of the work on the current branch, run when wanted, a Claude Code user types `/security-review`. Code outside that branch's changes is not examined by the command. When the need is greater depth, with several agents scanning a diff or an entire repository and with independent review of the resulting findings and patches, the tool to use is the Claude Security plugin.